Homeowners using a kitchen remodeling estimator type follow-up questions while countertop prices load. The app parks those questions in a queue until every price request is answered, and shows the agent as frozen in the meantime.

Neither habit is needed with async tools in Claude Managed Agents (beta), which let the agent respond to messages while its tool calls run. When the session goes idle with `requires_action`, the client can send the `user.message` right away, with calls still open. The agent can respond before a call's result arrives, though other orders are also correct and the app shouldn't rely on that one. The frozen indicator is wrong as well: the thread can go `running` after only some of the answers, or with no input from the client. The app can drop its queue and follow the status events on the stream.